When an Instagram Reel is ready to move to editing, its approved script, shot list, assets, captions, sound, exports and acceptance tests can be gathered into one practical handoff. The Claude marketplace plugin Instagram Reels Skills - Automations.app has an instruction-only skill that performs this compilation, and it appears on the listing as reels-editor-handoff.